**I set a Title filter with matches regex `hotfix` on my Claude Code scheduled task, but a PR called "Urgent hotfix for login" didn't trigger it. Doesn't regex search inside the string?**

In these filters it doesn't. The `matches regex` operator in a pull request filter for a Claude Code cloud scheduled task (research preview) tests the entire field value. The pattern `hotfix` therefore matches only a title that is exactly `hotfix`, with nothing before or after it.

To match any title containing the word, surround it with `.*`:

```
.*hotfix.*
```

If all you need is a literal substring, skip regex syntax and switch the operator to `contains` with the value `hotfix`.